A meeting-notes app has a database column full of Claude API keys that customers supplied so that they would pay for their own usage. The developer wants the column gone while customers keep paying.

Linked billing, part of Claude Platform OAuth (beta), does that. For each customer:

1. Link the customer and store their `connection_id`, which identifies the record tying their Claude organization to their user profile in your organization.
2. Stop using their key. Bill their requests as your app's operator service account, with `bill_to: "user_profile"` set in `billing_policy`.
3. Delete the stored API key and let the customer know that you deleted it.

Weigh two costs first. You pay for Message Batches, Claude Managed Agents, and billable code execution, and the requests run in your organization under your rate limits and data terms.